To get a demo of a social-media scheduling agent working quickly, a developer pastes the posting service's API key into the system prompt of her Claude Managed Agents agent. A colleague suggests sending it in the first user message, figuring it would be more temporary there.

Neither location is acceptable. Managed Agents stores prompts and messages in the session's event history, returns them from `events.list()`, and includes them in compaction summaries. A key placed in either spot is durably persisted and readable through the API for the life of the session.

In a cloud environment, she should first consider a vault `environment_variable` credential, which shows the agent's shell an opaque placeholder and substitutes the real key at egress. Where that does not fit, such as a self-hosted sandbox, she can declare a custom tool, let her own process make the call on an allowed `agent.custom_tool_use`, and reply with `user.custom_tool_result`.